**Team conventions for working with Claude Managed Agents**

These rules cover agents (stored, versioned configurations under `/v1/agents`) and `agent_with_overrides`, the session-creation form that changes `model`, `system`, `tools`, `mcp_servers` or `skills` for one session. Each rule carries its reason.

**1. Build every `tools` override from the complete list.** A supplied value replaces the agent's value in full and is never merged. Someone who sends only the tool they want to add gets a session that has nothing else.

**2. Remove MCP servers and their toolsets together.** To run without the agent's MCP servers, send one request that overrides `tools` to drop the `mcp_toolset` entries for those servers and clears `mcp_servers` with `null` or `[]`. Clearing `mcp_servers` alone returns 400 while such toolsets remain in the session's effective `tools`.

**3. State the geo whenever you override the model of a geo-pinned agent.** An `inference_geo` inside the `model` override is applied to the session and validated against the workspace's `allowed_inference_geos` at session create. Omitting it does not preserve the agent's pin. The `model` object is replaced whole, and the session falls back to the workspace's default inference geo.

**4. Keep archiving out of housekeeping.** `POST /v1/agents/{id}/archive` is the only way to retire an agent, since agents have no `delete`. It has no unarchive, and afterwards no new session can reference the agent, although existing sessions keep running. A production agent is never archived as routine cleanup. On this team, an archive requires the agent's owner to confirm that nothing still creates sessions from that ID.